Checking a user-generated content (UGC) video ad for truthful claims, endorsements, disclosure, user consent, policy fit and production readiness is a task covered by UGC Video Ads Skills - Automations.app, a plugin in the Claude marketplace. The material under review can be a script, a storyboard, footage or an edit. The listing assigns this work to the skill `ugc-compliance-qa`.